**Telling look-alike thinking errors apart**

A Claude API error that ends right after "Invalid `signature` in `thinking` block" is not the prefix check failure, though the two begin alike. Neither is one containing "cannot be modified", nor one concerning `budget_tokens`, `temperature`, or a prefilled reply. On models with preserved thinking, `claude-opus-5-5` among them, the prefix check failure states that the block is bound to a different conversation. When that statement is absent, the error may persist even after you set the beta option `thinking.block_binding.prefix_mismatch_behavior`.